**Meeting minutes: cost working group for a Claude API patent-search tool**

**Item 1: measuring the tool search trial.** The proposal was to compare input sizes through the token-counting endpoint, before and after enabling tool search with `defer_loading`. It was withdrawn because that endpoint rejects requests with server tools. *Decision:* issue the request with `max_tokens: 1` and record the billed input. The call is tiny but paid, so it needs spend approval before it runs.

**Item 2: a use for the token-counting endpoint.** Users paste invention descriptions of any length. *Decision:* count tokens at ingestion, ahead of the model call. Oversize submissions will be truncated, summarized, or sent to the Files API, and the product owner will choose among these options.

**Item 3: duplicate abstracts in search results.** The search tool returns a separate list for each sub-query, so one abstract can be printed several times within the same result. The first suggestion was to replace each repeat with "already shown above". It was rejected, since a pointer can lead the model to run the search again or to drop facts it needed. *Decision:* print each abstract once, tag it with all the queries that returned it, and preserve the label the model cites it by.

**Item 4: scope of item 3.** A member asked whether older results in the conversation history should be rewritten in the new format. They will be left as they are. Before the work starts, the group will check what share of input tokens the repeats represent, and it will drop the item if that share is small.